Look at what your Amazon Bedrock code calls, and the matching Claude offering follows:

| Your code uses | Offering |
| --- | --- |
| The Messages API at `/anthropic/v1/messages` | Claude in Amazon Bedrock (`bedrock-mantle`) |
| `InvokeModel` or `Converse` | Claude on Amazon Bedrock (`bedrock-runtime`) |
| An SDK client such as `AnthropicBedrock` | Claude on Amazon Bedrock (`bedrock-runtime`) |

Whichever row describes your code, its credentials come from the cloud platform.